gl-recon is one of four skills in the GL Reconciler plugin from the Claude marketplace. It reconciles the general ledger to the subledger for a trade date or a period, and it matches at the position or transaction level. Where the two sides differ, it surfaces the break and classifies it by likely cause. The plugin's listing recommends gl-recon for daily or month-end reconciliation.